The Vanta connector plugin in the Claude marketplace, which reads from and manages a trust management program within Vanta, lists tools that concern policies, controls, tests, evidence and documents. Among them are `createPolicies`, `checkRemainingPolicyDrafts`, `createControls`, `createPolicyControlMappings`, `assignTestOwnership`, `addDocumentsToEvidenceRequest` and `createCustomDocuments`. The connected organization's enabled features and the user's permissions determine which of these tools are available.